Mr. Bellamy, a high school history teacher, has months of lesson ideas in the Claude account he opened with his district email. A notice tells him the district is moving accounts into its own organization, and he has started pasting chats into a document one at a time.

An export is the way to keep a copy. During a Claude for Teachers account migration, teachers should export and download their data from Organization settings > Data and privacy before the 30-day deadline. This matters because not everything can move into the district's organization, and an account that does nothing closes at the deadline and will be deleted with its data, per Anthropic's data retention practices. If Mr. Bellamy can't export, he should contact Support, and he should do so before the deadline passes.